A patent-landscape explorer sends one question, and Claude then searches the web, fetches pages and runs code in several rounds before replying. The developer cannot insert caching markers between those rounds, since they happen on the API's side, and her request currently contains no caching at all.

The Claude API covers this automatically once prompt caching is enabled. When Claude uses a server tool such as web search, web fetch or code execution, the API places a cache breakpoint on the tool's result before the next iteration of the agentic loop. Later iterations in that request read the growing prefix from cache instead of reprocessing it.

One condition applies: the request must already have at least one `cache_control` marker. Requests without prompt caching get no automatic breakpoint. Adding `"cache_control": {"type": "ephemeral"}` to the last tool in her `tools` array meets the condition.